# `EPROTO` and `No required SSL certificate was sent` in Claude Desktop on 3P

`Unable to connect to API (EPROTO)` and `No required SSL certificate was sent` are two messages that sessions in Claude Desktop on third-party (3P) can fail with. Either can appear when the LLM gateway requires a client certificate and Claude Code doesn't have one. A passing **Test connection** doesn't rule this cause out. To fix it, set up a client certificate on the device.